The Skills Cookbook's skills/CLAUDE.md, in anthropics/claude-cookbooks, recorded the times it observed for generating documents with Claude's Skills, which are packages of instructions, code and resources for specific tasks. Excel files took about 2 minutes. PowerPoint took about 1-2 minutes, measured on simple presentations of 2-3 slides, and PDF files also took about 1-2 minutes. The guide added that generation times were consistent at 1-2 minutes for well-scoped examples.